A café manager has just hired a barista. He wants to check what the team is paid, get the new person on the books, and see where the café's business loan stands.

The "[Retiring] Intuit QuickBooks" connector for Claude handles these topics. Its listing promises fast read-only answers on payroll and QuickBooks Capital. He can look up payroll details, check his QuickBooks Capital loans, and view peer lending benchmarks.

For the new hire, the listing names two payroll changes beyond looking things up: when needed, a user can add an employee or set base pay. The loan features it describes are checks on loans and benchmarks.

This connector will be removed from the directory on Dec 22, 2026, and will stop working in January 2027, so the manager should move to "Intuit QuickBooks".